Sensitivity label blocking in Claude's Microsoft 365 connector is scoped to a Microsoft Entra tenant, which is an organization in Microsoft Entra. A Claude Owner or Primary Owner connects that tenant and chooses Microsoft Purview labels under **Organization settings > Data and privacy**. From then on, the block applies to everyone who connects with a work or school account from that tenant. The feature is available on Enterprise plans, with some exceptions.